Which identifier a protocol lists for a device depends on its FDA status: K-number with clearance date for 510(k) clearance, DEN-number with classification date for De Novo, and P-number with approval date for premarket approval (PMA). For an investigational device the wording is "Investigational device, IDE application [submitted/pending/approved], IDE number [if applicable]", where IDE means Investigational Device Exemption. Alongside the device name, manufacturer and location, and Class I/II/III classification with product code, these items make up the device identification in subsection 6.1 of protocols from Anthropic's clinical-trial-protocol skill (anthropics/healthcare).